**Q: I've worked with software for years but never with machine learning. What are the processes by which something like Claude actually learns? I'd like the right terms so I can read up.**

The two terms you want are pre-training and fine-tuning. Claude is a large language model (LLM), and LLMs like Claude learn through both of these processes, so an explanation that mentions only one is incomplete. Vast training datasets are also part of the picture: along with powerful computing and algorithmic breakthroughs such as the transformer architecture, they made these models possible. A good starting point is the video in the "Generative AI fundamentals" lesson of Claude Academy's AI Fluency Framework Foundations course, which explains how these systems learn through pre-training and fine-tuning.